**Q: When Claude Tag is working in one of our Slack channel threads, how can we tell it's still busy, and can we interrupt it? Also, it posted a notice when a guest joined.**

Both came with the Claude Code 2.1.280 release of September 22, 2026. It added Slack's native Working indicator, Stop button and thread title to Claude's threads in channels. The indicator stays up until Claude finishes, and pressing Stop interrupts the task.

The notice relates to guest settings. Under a Restrict or Channel only guest setting, the release added a short message in the Slack channel for cases where a guest joining, or the last guest leaving, changes how Claude responds there.